**Q: I want to pull Google Drive files into a Claude project that my whole team shares. That should just work, right?**

Not in a shared project. Google Drive files can be added to a project's knowledge base only in private projects.

Two other conditions apply. You need to have connected Drive to Claude first. On Team and Enterprise plans, an Owner also has to enable it before that.

With those in place, open a private project, find "Context" or "Files" on the right side of its main page, and click "Add" or "+" to add Drive files from that menu. The same menu handles direct uploads of file types such as PDF, DOCX, CSV, TXT and HTML.